# The `analyze_citeseq` pipeline

The scvi-tools skill in Anthropic's Bio-Research plugin (repository anthropics/knowledge-work-plugins) includes a reference on analyzing CITE-seq data, which pairs RNA with surface protein measurements, using the totalVI model. That reference gathers the analysis into one function:

```python
def analyze_citeseq(
    adata_rna,
    adata_protein,
    batch_key=None,
    n_top_genes=4000,
    n_latent=20
):
```

Both inputs are AnnData objects holding raw counts. The function returns a tuple of the processed AnnData and the trained model:

```python
adata, model = analyze_citeseq(adata_rna, adata_protein, batch_key="batch")
```

Alignment comes first. Cells are restricted to those found in both modalities with `adata_rna.obs_names.intersection(adata_protein.obs_names)`. The protein matrix is placed in `obsm["protein_expression"]` and the protein names in `uns["protein_names"]`.

Quality control follows. Mitochondrial genes are recognized by the prefixes MT-, mt- and Mt-, which cover human and mouse data. Cells remain if `pct_counts_mt` is below 20, and genes remain if they occur in at least 3 cells.

Preparation and training are next. Counts are copied to `layers["counts"]`, and the data is reduced to highly variable genes chosen with `flavor="seurat_v3"`. After `scvi.model.TOTALVI.setup_anndata` is called, the model trains with `max_epochs=200, early_stopping=True`.

The final stage collects results. The joint latent space goes into `obsm["X_totalVI"]`. The call `model.get_normalized_expression(return_mean=True)` returns normalized RNA first and denoised protein second, and these are written to `layers["totalVI_normalized"]` and `obsm["protein_denoised"]` respectively. Neighbors are computed on `X_totalVI`, followed by UMAP and Leiden clustering.